**`client.beta.environments.work.poller()` (Anthropic TypeScript SDK)**

`client.beta.environments.work.poller({ environmentId, environmentKey })` returns a `WorkPoller`, a beta helper for self-hosted environments that serve managed-agents sessions. It does polling only. The poller claims work items and yields each one to your `for await` loop, and it stops the item when your loop body returns.

```ts
for await (const work of client.beta.environments.work.poller({
  environmentId: process.env.ANTHROPIC_ENVIRONMENT_ID!,
  environmentKey: process.env.ANTHROPIC_ENVIRONMENT_KEY!,
})) {
  console.log(work.id);
  // the item is stopped when this body returns
}
```